**From claude.ai labels to JSON: a translation sheet for Claude Tag**

Organization owners describe Claude Tag settings with the labels that they see in claude.ai. A script that calls the Claude Tag API (beta, Claude Enterprise organizations only) needs the matching `type` inside an object. This sheet covers the two object-valued settings.

**How Claude participates** is `reply_mode`:

| The owner says | `type` | Behavior |
| --- | --- | --- |
| **Respond automatically** | `automatic` | Claude reads along and replies when it can help, and it can stop reading a quiet or busy channel on its own |
| **Always awake** | `always_awake` | The same, except that Claude doesn't stop reading on its own |
| **Only when @-mentioned** | `mention_only` | Claude replies to an @-mention, with exceptions for threads that it's in and for code channels |
| **Start a thread session for every top-level message** | `thread` | A workspace member's new top-level message gets a session in a thread, though some messages don't start one |

The `always_awake` and `thread` modes might not be available.

**How should Claude work in channels with guests** is `guest_policy`, which governs everyone in the channel while a Slack guest is there:

| The owner says | `type` | Behavior |
| --- | --- | --- |
| **Full access** | `allow` | Claude answers |
| **Restrict** | `restrict` | Claude doesn't answer |
| **Channel only** | `channel_only` | Claude answers with only the Bundles attached to the channel itself |

Setting `channel_only` returns `400` if it isn't available to the organization.

A request for "Always awake, Full access" becomes this Update Slack Channel body:

```json
{
  "settings": {
    "reply_mode": {"type": "always_awake"},
    "guest_policy": {"type": "allow"}
  }
}
```